Kenji, a data engineer, logged in to his team's metrics service this morning and used it in a chat. In the afternoon he moved to a coding session and found that he wasn't signed in there. He suspects that the first login failed.

It didn't. In Claude Desktop on 3P, a plugin can bring a remote MCP (Model Context Protocol) server, which appears as a connector. When that server requires OAuth, every user signs in twice: once for **Code**, and once for the rest of Claude Desktop. Kenji has only done the second.

The route is the same in both places. He goes to **Plugins**, selects the plugin, and finds the server's row under **Connectors**. Repeating this from **Code**, while a local Code session that loads the plugin is running, gives him the missing sign-in.